A worker's environment key for a self-hosted Claude Managed Agents server should be replaced if a developer's worker sent it to `api.anthropic.com`. This can occur when `ant beta:worker` commands run without `ANTHROPIC_BASE_URL` set, since those commands ignore `--profile`. With the variable set to the server's URL, the worker commands reach the self-hosted server:

```bash
export ANTHROPIC_BASE_URL=https://cma.example.com
```